**Sharing a Bash guardrail with a team in Claude Code**

A team can have Claude Code run the same check ahead of Bash calls for everyone. Hooks are registered in a settings file, so the guardrail is written as a PreToolUse entry that matches `Bash` and points to a script:

```json
{"hooks": {"PreToolUse": [{"matcher": "Bash", "hooks": [{"type": "command", "command": "${CLAUDE_PROJECT_DIR}/.claude/hooks/redact-secrets.sh", "args": []}]}]}}
```

Running `chmod +x` on `redact-secrets.sh` makes it executable. For teammates to get the hook, the entry goes in `.claude/settings.json`, and that file is committed.